**Two places for GitHub credentials in a Managed Agents session**

GitHub credentials show up in two spots when a Claude Managed Agents session (beta, Java SDK) mounts a repository. The credential for GitHub MCP is stored in a vault, and the session references that vault by ID through `.addVaultId(vault.id())`. The token for the mounted repository, for instance one beginning with `ghp_`, travels with the repository resource. It is set by calling `.authorizationToken("ghp_your_github_token")` on the `BetaManagedAgentsGitHubRepositoryResourceParams` builder.